Resending a request the instant it is rejected looks harmless in a script that evaluates a Claude app, but it has two bad effects under rate limits. Cost multiplies without anyone seeing it happen, and a passing 429 can grow into the collapse of the whole batch of test cases. The fix for 429 and overloaded responses is to wait a varied interval between tries and to stop at a maximum number of attempts, which together are called jittered backoff with an attempt cap.